**Q: Our UI needs a "Stop" button for Claude Managed Agents workflow runs. What should it do, and how do we know it worked?**

Have the button send a `user.message` asking the agent to stop its runs. In Managed Agents (beta), no client event ends a run directly, and `user.interrupt` only stops the agent's turn. The text can be simple:

```text
Stop all of your workflow runs.
```

A stopped run ends with `result.type: "stopped"`, so watch for each run's `workflow_run.status_ended`. Two states reject the message with 400. If the session is `idle` with `requires_action`, answer the waiting tool calls first (with async tools, it's usually accepted). If it is `idle` with `budget_reached`, raise or remove the budget first.